With `fallbacks: "default"`, server-side fallback (Claude API beta `server-side-fallback-2026-07-01`) doesn't always find a model to retry on. The original refusal stands when its category has no recommended model, and also when the category is excluded from server-side fallback. Models outside your access are removed silently, with no error, and the refusal stands if that empties the category. A requested model that has no fallback models simply handles the request by itself.